A procurement officer at a bank receives separate AI requests from researchers, quants, spreadsheet-heavy associates and an internal development group. She would prefer to buy one tool and asks whether that is typical.

Anthropic's guide "Claude for the financial industry" says most financial services firms run more than one Claude product, each matched to a kind of work:

- Claude, for chat and research.
- Claude Cowork, for project-level work across files and apps.
- Claude Code, for quantitative and engineering teams.
- Claude for Microsoft 365, for the hours spent in Excel, PowerPoint and Word.
- The Claude Platform and Claude Managed Agents, for building and deploying custom applications on Claude.

By that mapping, the researchers' request points to Claude, the quants' to Claude Code and the associates' to Claude for Microsoft 365. If the developers intend to build and deploy their own application, the Claude Platform and Claude Managed Agents are the listed fit.